**Q: Terse one: under Anthropic's scope prompt for Claude Fable 5.1, when do tests get committed, and how many?**

In two cases: the task asks for tests, or the repository already keeps tests for that kind of change. The amount is roughly one focused test per stated behavior, sized like the neighboring test files. Verification is a separate matter. Claude Fable 5.1 may check its work however it likes, and scratch scripts need not be kept, but they must not become extra permanent test files. The prompt's wording:

```text
Verify your work however you like; scratch scripts and quick checks need not be kept. Commit tests only where the task asks for them or this repository already keeps tests for this kind of change, sized like the neighboring test files — roughly one focused test per stated behavior — and don't turn scratch checks into additional permanent test files.
```